**Reading a Win-Rate Table from a Pairwise Claude Eval**

The table below holds illustrative results for a Claude feature that writes product descriptions. A pairwise judge compared each variant's outputs with saved reference outputs, case by case.

| Variant | Win vs. baseline | Win vs. v3 |
|---|---|---|
| baseline | 0.50 | n/a |
| v3 | 0.97 | 0.50 |
| v4 | 0.98 | 0.61 |

**What kind of number is this?** A win rate is relative. It answers comparative questions, such as a migration or v1 against v2. An absolute score per case, or any score when no baseline exists, comes from a pointwise rubric that grades one output alone.

**Why does the baseline show 0.50?** Its rows carry the neutral value, `win = 0.5`. Leaving the primary metric missing on the reference variant breaks the report.

**Why are rows from different rounds comparable?** The baseline's outputs were saved once, under paths like `baseline/ref/<id>.html`, and never regenerated. Regenerating them would silently alter what "win rate" means between hillclimbing rounds (repeated change-and-measure iterations).

**Why two columns?** Once v3 neared 100%, the first column could no longer separate variants. The v3 outputs were frozen as a second reference, the original stayed, and both columns carry forward.

**What is absent?** Any sign of mode collapse, where all outputs converge on one style. Each description can beat the baseline individually while the set grows uniform, and a per-case judge cannot see that. If uniformity is a risk for the app, the table needs a programmatic or set-level diversity metric too.